The Send to Anthropic button was removed from Claude Desktop's diagnostic report in v4.16336.0 (2026-11-03), for third-party (3P) deployments. Sharing a report is still possible by way of a file. Open Help > Troubleshooting > Generate Diagnostic Report and export the report to a file from there.